**Design note: three rules for the layer between Claude and your tools**

A tool loop on the Claude API handles three kinds of content: the assistant message that requests a tool, the inputs Claude supplies for that tool, and the `tool_result` block that returns the output. Each needs different treatment.

**Assistant messages pass through untouched.** Keep the complete assistant message and resend it without changes, adding the `tool_result` after it. An application that alters the `thinking` or `redacted_thinking` blocks in that message will fail when it continues the conversation after the tool call. The failure is a 400 `invalid_request_error` whose message includes `` `thinking` or `redacted_thinking` blocks in the latest assistant message cannot be modified ``. Seeing that text means the application changed the thinking blocks before returning them.

**Tool inputs are parsed before any comparison.** The serialized JSON of a tool input varies between Claude model versions in how Unicode and forward slashes are escaped. Logic that compares strings on tool inputs can therefore break with newer models. Decode the input with `json.loads()` in Python or `JSON.parse()` in JavaScript, and run every check against the decoded values. No part of the system should match against the raw serialized text.

```javascript
function readPath(serializedInput) {
  const input = JSON.parse(serializedInput);
  return input.path;
}
```

**Tool results hold only data.** Developer instructions go elsewhere. On supported Claude models, a mid-conversation system message, meaning a system message sent partway through the conversation, can carry directions that would otherwise end up in a `tool_result`, where Claude may regard them as untrusted. A `user` turn after the result block is the other option.